**I've done particle systems in game engines. How does the slack-gif-creator skill handle an explosion without one?**

With a small hand-written update loop. Anthropic's slack-gif-creator skill describes its explode or particle-burst concept as particles radiating outward, each generated with a random angle and velocity. Every particle's position is then advanced by its velocity, and gravity is added to the vertical velocity:

```python
x += vx
y += vy
vy += gravity_constant
```

Here `vx` and `vy` are the particle's horizontal and vertical velocities, and `gravity_constant` is the amount of gravity added at each update. To finish the burst, the particles fade out over time as their alpha, or opacity, is reduced.